**`ClaudeSDKClient` for a continuous conversation (Python Agent SDK)**

`ClaudeSDKClient` reuses one session across many exchanges, so Claude remembers earlier messages while the client stays connected. Create it with your options, call `connect()` a single time, send every user message through `query()`, and call `disconnect()` at the end. The fragment below belongs inside an `async` function.

```python
client = ClaudeSDKClient(options)
await client.connect()

while True:
    user_input = input("You: ")
    if user_input.lower() == "exit":
        break
    await client.query(user_input)
    async for message in client.receive_response():
        print(message)

await client.disconnect()
```